Two signatures with dates document consent in a trial: one from the participant, or a legally authorized representative (LAR), and one from whoever obtained consent. The participant keeps a copy, study records hold the original, and the medical record notes that consent was given. Adults use an informed consent form (ICF), any minors under 18 give assent, and optional consents cover genetic research and future use of specimens or data. Anthropic's clinical-trial-protocol skill, in the anthropics/life-sciences repository, specifies these documents in Section 10.1.